**Q: Is there a systematic procedure for finding the cheapest Claude model that still does the job?**

Yes, the stepping-down method, which needs an eval for your Claude API workload.

1. Sweep effort on the current model first, testing lower settings against the eval.
2. If `low` passes, drop one model tier, after confirming which parameters and effort levels that tier supports.
3. Reset effort to that tier's default.
4. Sweep down again from that default.

Move one notch at a time and run the eval at each. If `low` passes on the new tier as well, repeat the cycle. Once no cheaper tier exists, model selection is exhausted as a cost lever, and you should report that plainly instead of inventing another step.